**Q: I have other variables in the Telegram plugin's `.env` file. If I save a new bot token through the configure command, won't it overwrite the file and wipe them?**

No, the instructions call for keeping them. When you pass a token to `/telegram:configure`, the skill in the Telegram plugin from Anthropic's claude-plugins-official repository tells Claude to:

1. Trim whitespace from the token.
2. Run `mkdir -p` on the state directory (by default `~/.claude/channels/telegram`).
3. Read any existing `.env`, add or update the `TELEGRAM_BOT_TOKEN=` line, and preserve the other keys. The value is written without quotes.
4. Run `chmod 600` on `.env`, because the token is a credential.
5. Confirm, then show the same status that the command gives with no arguments, so you can see where the setup stands.